**Q: In the DCF I just reviewed, most of the value comes from the years after the forecast. How much is too much, going by Anthropic's dcf-model skill?**

The value from those later years is the terminal value, and the dcf-model skill in the anthropics/financial-services repository includes a sanity check for it. Terminal value should represent 50-70% of enterprise value, which is the sum of the discounted forecast cash flows and the discounted terminal value. When the share is above 75%, the skill warns that the discounted cash flow (DCF) model may be over-reliant on terminal assumptions. A low share is flagged too: below 40%, the skill says to check whether the terminal assumptions are too conservative.